The top-level `traces` and `workspaces` objects are parts of a Claude API telemetry destination (an OpenTelemetry export target), as returned by the beta endpoint `GET /v1/organizations/telemetry_destinations/{destination_id}`. `traces` has the fields `content_mode`, `enabled`, `endpoint_url` and `max_content_bytes`, and `workspaces` gives the workspace coverage. An example with placeholder values:

```json
"traces": {
  "content_mode": "metadata_only",
  "enabled": true,
  "endpoint_url": "endpoint_url",
  "max_content_bytes": 0
},
"workspaces": {
  "type": "all"
}
```